Memory and storage metrics in Claude for M365 go to Anthropic with coarse figures. The metric for a conversation that the browser could not copy into storage carries the device's RAM as the browser rounds it, and the memory limit for the add-in's scripts in 1 GB bands. When the browser refuses to save a chat for lack of room, a metric carries how much the add-in has stored in the browser, in broad ranges instead of exact figures. No metric carries the storage byte counts.